**Is the extra "s" in `TryPickCitationsWebSearchResultLocation` a typo?**

*A teammate's pull request has it, and I was about to "fix" it to match the other citation methods.*

Leave it as written, because that is the real name. The `TextCitation` union in the Claude API's C# SDK, which represents one citation on a text block, has five accessors, and they use two spellings.

The three for documents are singular:

- `TryPickCitationCharLocation`
- `TryPickCitationPageLocation`
- `TryPickCitationContentBlockLocation`

The two for search results and web search results are plural:

- `TryPickCitationsSearchResultLocation`
- `TryPickCitationsWebSearchResultLocation`

To keep them straight, check for the words `SearchResultLocation` at the end: both names that end that way put `Citations` after `TryPick`. The class `CitationsSearchResultLocation`, which you match in a `switch` on `citation.Value`, has the plural as well.